**Question: Why can't I print `result.result.message.content` as a string? This is a successful item from a Claude batch, in TypeScript.**

Because `content` is a list of blocks, not a string. For a Message Batches API result whose `result.result.type` is `"succeeded"`, the model's reply is at `result.result.message`. To get the words, loop over its `content`, keep the blocks where `block.type === "text"`, and read `block.text`:

```typescript
if (result.result.type === "succeeded") {
  for (const block of result.result.message.content) {
    if (block.type === "text") {
      console.log(result.custom_id, block.text);
    }
  }
}
```

This snippet belongs inside the `for await` loop over `client.messages.batches.results(messageBatch.id)`. Check for `"succeeded"` first, since errored, canceled and expired results need different handling.